**How much does a continued helper remember?**

A data engineer named Tomás sent a Claude Code subagent (an assistant with its own context window) to trace a broken nightly pipeline. It ran many commands and launched background subagents of its own to read logs. Tomás wants a follow-up and wonders whether he has to write a recap first.

He doesn't, provided he asks Claude to resume that subagent. A resumed subagent keeps its full conversation history: all previous tool calls, their results, and its reasoning. The history also includes the results that its own background subagents delivered while it ran.

His version matters. Before Claude Code v2.1.304, a subagent that Claude messaged or resumed right after it finished could forget its most recent work. If Tomás sees the last steps missing on an older version, that behavior is a possible explanation.